The extended thinking budget, which a Messages API request sets with `thinking.type: "enabled"` and `budget_tokens`, is not a setting that Claude's Managed Agents exposes. Managed Agents picks the thinking mode from the agent's model. For a Claude 4.5 model, it enables manual thinking (reasoning against a token budget) by itself, and the size of that budget is fixed and outside the developer's control. For a newer model, it runs adaptive thinking. The control left to the developer is effort, set on the agent's model.